Restaurant reviews go in, a one-word sentiment label comes out: a dining app makes one Claude API call per batch of text, and eval scores barely move when effort changes. Its developer has heard that stronger models at low effort are often cheapest and wonders whether that applies here.

Probably not. Input-heavy, single-shot, effort-flat workloads are the exception class in a Claude model × effort cost search, because per-token price dominates their cost.

The procedure still starts in the usual place. The staircase walk, which steps down a model tier on a pass of the quality floor and up an effort notch on a fail, enters at the highest cost-plausible new-generation tier at low effort. For this workload it is expected to step down tiers quickly, so the developer should reserve repeat runs for the bottom rows of the grid.